**Q: I work at a legal aid organization. My understanding is that the product-legal interview keeps its escalation structure for us and just renames the roles. Is that correct?**

That is correct. For government, legal aid or clinic users, the `cold-start-interview` skill of the product-legal plugin in Anthropic's anthropics/claude-for-legal repository tells Claude to keep the escalation structure but relabel the roles. The replacement is the supervision chain used in that setting: supervising attorney, director, oversight committee. One more item belongs to this branch, which is that Claude is told to ask about any restrictions on your practice.